**DirectoryAdded hooks and the sandbox**

*I run Claude Code with sandboxing and want a hook for when I `/add-dir` another repo. Two worries: could the hook run before the sandbox knows about the new folder, and is my script confined by the sandbox too?*

On timing, you're safe. Claude Code refreshes its sandbox and permission state first and fires the DirectoryAdded event afterward, so by the time your hook starts, sandboxed tools can already see the added directory. The same ordering holds when an SDK client adds the directory with the `register_repo_root` control request.

On confinement, the answer is no: the hook commands themselves run unsandboxed. A dependency install script attached to DirectoryAdded executes outside the sandbox, even though sandboxed tools have had their view updated.